**Q: How do startups typically get from an internal Claude Code experiment to something customers use?**

A: "The Claude Code guide for startups" (August 20, 2026) reports one pattern heard repeatedly in its interviews with more than a dozen companies. First, the team builds an internal agent with Claude Code. Next it dogfoods the agent, meaning it uses the agent internally. Then, depending on the response, it promotes the agent to a customer-facing product. Promotion is conditional on how the internal use goes. For the customer-facing version, the startups often used the Claude API, the SDK, or Claude Managed Agents. The guide's fifth rule, "Prototype, dogfood, productionize," names these three stages.